**I've just installed the Zoom plugin for Claude and I've never touched the Windows Meeting SDK. There are so many guides! Where do I begin, and what comes after that?**

For newcomers, the plugin's `zoom-meeting-sdk-windows` skill (in anthropics/knowledge-work-plugins) lays out a seven-step order for learning the Zoom Windows Meeting SDK:

1. Read the architecture pattern in `concepts/sdk-architecture-pattern.md`.
2. Fix build errors with `troubleshooting/build-errors.md`.
3. Implement JWT authentication from `examples/authentication-pattern.md`.
4. Fix callback issues using `troubleshooting/windows-message-loop.md`.
5. Implement the required virtual methods listed in `references/interface-methods.md`.
6. Capture video with `examples/raw-video-capture.md`, which is optional.
7. Troubleshoot anything left with `troubleshooting/common-issues.md`, which holds a diagnostic checklist and error code tables.